**How a large language model comes to behave as it does**

The word "AI" covers many kinds of system. Claude Academy's course "AI capabilities and limitations" separates generative AI from classification and prediction AI, then concentrates on large language models in general. Two training stages, pretraining and fine-tuning, take a raw text predictor and turn it into a helpful assistant. The process leaves marks on behavior, which the course calls fingerprints: sycophancy, verbosity, over-caution and loose confidence calibration.

Four properties describe the resulting system, each one a spectrum with capability at one end and limitation at the other. Next Token Prediction explains the origin of answers. Knowledge concerns what the model knows and why it can be wrong with confidence. Working Memory is whatever the model is attending to at the moment, and Steerability is the degree of control that instructions provide.

Next Token Prediction is the core generative mechanism. The model assembles every answer one token at a time, predicting at each step what should follow. On well-worn paths, such as summarizing a report or reformatting text, this works excellently. The same mechanism can yield statements that sound true and are not, such as a confidently presented citation to something that doesn't exist.

Knowledge follows from the training data. In the course's account, a model knows what appeared there frequently, recently and consistently. Mainstream topics and popular languages are therefore strong ground, while rare, recent, niche or contested subjects are weaker. A person who judges where a question falls along that range can tell when to trust the answer and when to supply sources of their own.